**Code review: update reminders in a Python agent loop on the Claude API**

The change under review nudges a tool-calling agent on `claude-sonnet-5-5` to tell the user what it is doing. It uses a turn-scoped system message, a beta `system` entry whose instruction ends at the next user message. Here `results` holds the step's `tool_result` blocks, and `REMINDER` is the text asking for an update.

```python
messages.append({"role": "user", "content": results})
messages.append(
    {"role": "system", "content": REMINDER, "clear_at": "next_user_message"}
)
# before the next reminder:
messages = [m for m in messages if m["role"] != "system"]
```

**Placement is right.** The reminder follows the user message containing the tool results, which is where it belongs.

**It fires on every step.** A reminder should wait for several steps in which the user saw nothing, and it needs a ceiling. Claude Sonnet 5.5 can interpret frequent text after tool results as a prompt injection, so give up after two or three reminders if the turn remains quiet.

**It deletes history.** Drop the filter line. Old reminders should stay in `messages`, which keeps the prompt cache matching and preserves the validity of later thinking blocks.

The suggested version uses `quiet_steps` for consecutive silent steps and `reminders` for nudges sent, with Anthropic's example values of five and three:

```python
QUIET_LIMIT = 5
MAX_REMINDERS = 3

messages.append({"role": "assistant", "content": response.content})
if response.stop_reason != "tool_use":
    break
messages.append({"role": "user", "content": results})
# update quiet_steps here
if quiet_steps >= QUIET_LIMIT and reminders < MAX_REMINDERS:
    messages.append(
        {"role": "system", "content": REMINDER, "clear_at": "next_user_message"}
    )
    quiet_steps = 0
    reminders += 1
```

Resetting `quiet_steps` after each reminder spaces the nudges five silent steps apart.